A new Admin API key and an eligible standalone Claude Console test organization are all that an Activity Feed test requires; Claude Enterprise is not involved. The Activity Feed is the Compliance API's log of organization events. An organization admin enables the Compliance API there by the process used in production, then queries the feed with the key. If `platform.claude.com/data-controls/compliance` returns a page-not-found error or lacks the **Compliance API** section, self-service enablement is unavailable to that organization.